**Q: I've used Claude through our Team plan for ages and built my whole routine around it. Is my seat safe, or could somebody in the organization actually cut me off?**

Your access can be removed. The Team plan is one of the two Claude for Work plans (Enterprise is the other), and on both, Primary Owners can remove a member's access to the Claude for Work plan account if necessary. The Primary Owner is the person your organization designated to manage members' Work accounts and all the data tied to them, and removing access is part of that role. Your organization may also have internal policies on using Claude for Work, and the Primary Owner is the person to ask about those.